After moving his laptop to Ubuntu 24.04, a robotics hobbyist wants to know what to change before sandboxing his build scripts. He uses Anthropic Sandbox Runtime (srt), whose Linux sandbox consists of bubblewrap and a seccomp isolation layer. Both need user namespaces that carry capabilities. Ubuntu 24.04 and later enable `kernel.apparmor_restrict_unprivileged_userns` by default, and that setting allows `unshare(CLONE_NEWUSER)` but strips the capabilities from the namespace it creates.

The srt README gives two fixes. He can turn the restriction off:

```bash
sudo sysctl -w kernel.apparmor_restrict_unprivileged_userns=0
```

Alternatively, he can leave the setting alone and add an AppArmor profile that grants `userns` to the relevant binaries.